**Same input, different working directory**

A call with a relative file path waits for your decision. Meanwhile another call moves the shell to a new working directory, sets an environment variable, or rewrites a file. You then allow the first call, and it reads whatever state is now in place. Your decision covered the input that the call carried, not the files or shell state behind it. That is the reach of a confirmation in Claude Managed Agents (beta) when the agent calls tools from scripts through async tools.